The `setup.enabled` key in Anthropic's MCP tunnel Helm chart controls whether the chart provisions credentials itself. MCP tunnels on Claude Platform are in research preview. Setting the key to `false` selects the path without programmatic access, meant for operators who would rather not set up Workload Identity Federation. Three things change in that mode: the chart makes no API calls, the setup component (which otherwise fetches the tunnel token and registers a CA) does not run, and no cert-renew CronJob is installed.

```yaml
setup:
  enabled: false
```